Two places on Wei's laptop disagree about whether the company's plugin catalog should refresh itself, and Wei, a platform engineer, wants to know which one Claude Code obeys.

For each marketplace (a catalog of plugins), Claude Code decides on auto-update by taking the first of three rules that applies:

1. `autoUpdate` on the marketplace's `extraKnownMarketplaces` entry in a settings file
2. `autoUpdate` on its entry in `known_marketplaces.json`, the per-user record of fetched marketplaces under `~/.claude/plugins/`
3. The default for that marketplace

Wei should look at the settings files first, since a value there wins over `known_marketplaces.json`. The default matters only when neither place sets `autoUpdate`.

Environment variables can override all three: `DISABLE_UPDATES=1`, `DISABLE_AUTOUPDATER=1`, or `CLAUDE_CODE_DISABLE_NONESSENTIAL_TRAFFIC=1` turns auto-update off for every marketplace unless `FORCE_AUTOUPDATE_PLUGINS=1` is also set.